A QA engineer, Hana, tests a desktop application on macOS. Before she lets an AI agent press its buttons, she wants to know which system mechanisms the agent would use to reach windows and controls.

For MacOS-MCP, a lightweight MCP server listed in the Claude marketplace, two mechanisms are named under the feature "Native macOS Integration." The server interacts with applications, windows and UI elements through the macOS Accessibility API and the Quartz event system. UI elements here are the parts of an interface that a person works with, such as the buttons Hana wants pressed. The Accessibility API also appears on the setup side: among the minimum requirements of MacOS-MCP, Accessibility permissions must be granted to the terminal or application running the MCP server. Hana would grant those before starting her tests.